A server address can stay out of your Python code while a proxy is configured inside it. For the Anthropic Python SDK, put the address in the environment:

```bash
export ANTHROPIC_BASE_URL="http://my.test.server.example.com:8083"
```

Then build the client with the proxy, importing both classes from `anthropic`:

```python
from anthropic import Anthropic, DefaultHttpxClient

client = Anthropic(
    http_client=DefaultHttpxClient(proxy="http://my.test.proxy.example.com"),
)
```

If you prefer to see both settings side by side, the constructor argument that does the job of `ANTHROPIC_BASE_URL` is `base_url`, and it can be passed together with `http_client`.